**Including Chat and Cowork unified in totals**

Chat and Cowork unified belongs in any sum of spend, tokens, or messages for Chat and Cowork in a Claude Team organization's reports. The line holds the chat and Cowork usage of members who have access to the new unified Claude experience, which joins the two products. A total built from only the Chat and Cowork lines misses that usage, so the numbers seem to fall as more members move over.